Giving one engineer access to a single workspace, while keeping another engineer out, can't be done by editing a member list on Claude Platform on AWS. The platform doesn't currently let anyone add users to or remove them from individual workspaces. Deciding who belongs to the organization doesn't go through the Admin API either, and some parts of that API are unavailable here. Both jobs belong to AWS IAM, and for workspaces that means IAM policies written against the workspace's ARN.